**What a Claude Tag disconnect keeps and loses**

A disconnect in Claude Tag means the sandbox, the machine running a Slack thread's session, stopped partway through a turn. The thread's conversation is left intact. So is anything Claude pushed to a branch, opened as a pull request, or posted into the thread. The risk falls on files and drafts stored only on the stopped machine, which may not carry over if Claude moves to a fresh one.